Before recommending a hosting add-on to his teammates, a backend developer wants to know what it actually contains and which outside address it talks to.

For Server4Agent, a plugin in the Claude marketplace that publishes AI-built apps, the listing answers under "What's included." There are two components, and their names differ only in capitalization. The first, Server4agent with a capital S, is a connector, and it connects to mcp.server4agent.com. The second, server4agent in lowercase, is the part for building and hosting projects. Its description covers web pages, sites, apps, APIs, bots and scheduled jobs, placed at a live URL on a persistent server.

His note to the team can therefore be short: the Server4Agent plugin includes one connector pointed at mcp.server4agent.com and one build-and-host component named server4agent.